A tabletop role-playing app has Claude narrate a campaign from a long, cached book of world lore. To save money, the code lowers the top-level effort for tavern small talk and raises it for battles. Cache hits fall whenever the scene changes.

The switch itself causes the misses. On the Claude API, `thinking.type` and the top-level effort are both part of the prompt that gets cached. Changing either one during a conversation can make cached content stop matching.

The developer should choose one `thinking.type` and one top-level effort at the start of the campaign and keep both fixed for the whole conversation. The app can still give a battle more reasoning than small talk by using per-message effort, which changes effort partway through a conversation and keeps the cache.